A researcher at a weather-data startup has written a separate custom tool for each chore her assistant performs: one counts rows in spreadsheets, one searches scripts, and one archives a folder. Every new chore means another function to maintain.

One Claude bash tool can cover these file operations. With `{"type": "bash_20250124", "name": "bash"}` in the request's `tools` list, Claude asks for ordinary shell commands and her application runs them in a session that it owns. Common examples include:

```bash
wc -l *.csv && ls -lh *.csv
find . -name "*.py" | xargs grep "pattern"
tar -czf backup.tar.gz ./data
```

The first command processes data by reporting line counts and sizes of the CSV files. The second searches Python files for a pattern, and the third creates a compressed backup of `./data`. The application keeps one bash process alive, so `backup.tar.gz` and the working directory remain available to later commands.